**What has Millennium's leadership said about working with Anthropic?**

Vlad Torgovnik, Chief Information Officer at Millennium, commented in Anthropic's August 6, 2026 announcement of the digital risk analyst. He said Millennium believes "AI can help set a new bar for what our people can achieve," and called the work with Anthropic a great example of that. In his words, it shows how AI is driving innovation in core parts of Millennium's business "while keeping human judgment at the center of decision making." He added that Millennium was excited to keep working with Anthropic on finding new ways AI can add value to the business.